**Trade dress cross-flag in design patent triage**

The trade dress cross-flag in the infringement-triage skill (ip-legal plugin, anthropics/claude-for-legal) notes that the ornamental-shape facts behind a design patent dispute are usually also a trade dress question under Lanham Act §43(a) (15 U.S.C. §1125(a)). Product configuration trade dress requires secondary meaning, per *Wal-Mart Stores, Inc. v. Samara Bros., Inc.*, 529 U.S. 205 (2000), and must be non-functional, per *TrafFix Devices, Inc. v. Marketing Displays, Inc.*, 532 U.S. 23 (2001). Claude is told to flag it as a parallel track, since the tests differ but the evidence overlaps.